**Q: We run GitLab, Amplitude, Stripe and Vercel. Do I have to work out the Claude Tag setup for any of those myself?**

No, all four have connection guides for Claude Tag. GitLab is listed under code, Amplitude under product analytics, Stripe under billing, and Vercel under deployments. Each guide covers one service and gives the dedicated account to create, the credential to paste into the connect form, and the **Allowed websites** value, which is the URL to allow. For each of the four, connect an account dedicated to Claude and not a personal login. Members of any channel where the connector applies can use it through Claude and reach whatever the account reaches.